Nobody on the team at a book-publishing house recognizes one trust entry attached to Claude's connection to the manuscript tracker. An administrator already disabled it, and the developer considers the puzzle closed.

Revoking isn't the end of it on a Claude Enterprise MCP tunnel. If nobody can account for a certificate authority (CA) listed under **Certificates** on the tunnel's page, also follow the response for a compromised tunnel, even if the Owner revoked that CA.

One exception exists. A single entry for a CA that an install lost counts as accounted for, so ask whether an install once lost its stored CA. The exception doesn't hold if that CA's key could be exposed; the compromised-tunnel response applies then too. Owners reach the page from **Organization settings > Tunnels** in claude.ai. Research preview tunnels are covered on release 3.0.0 or later.